Kwame records programming tutorials and wants an uncluttered terminal. The small badge under Claude Code's prompt, which tracks his branch's merge request, distracts viewers, so he has been cropping it out in editing.

The global config key `prStatusFooterEnabled` removes it. The Boolean defaults to `true`; setting it to `false` makes Claude Code skip the footer's pull request and merge request check and hide the badge. He sets it in `~/.claude.json`, since Claude Code ignores the key in `settings.json`:

```json
{
  "prStatusFooterEnabled": false
}
```

The `/config` row **Show PR status footer** controls the same setting. Kwame should know one exception before recording: a session he attached to from agent view can still show a plain link to a pull request linked to that session.